**A channel Bundle's allow entry matches the request, but the credential lives in our organization's Bundle. Since Claude Tag stops at the first matching level, is the credential skipped?**

Usually it's still applied. Agent Proxy's order in an Anthropic-hosted environment (channel, workspace, Slack defaults, wider Bundles) has three exceptions, and yours is the first: a request that an allow entry lets through usually still gets a matching credential from a wider level. Second, read-only domain entries, those with `read_only` set to `true`, can have a priority that the API doesn't show. The third may affect you directly: a channel with channel-only access can't use credentials from its workspace or any wider level, so check whether your channel has it. The Claude Tag API is in beta and available only to Claude Enterprise organizations.